An agent with no context management can fail gradually or abruptly, depending on window size. With 1M tokens, available on Claude Opus 4.6 and Claude Sonnet 4.6, it finishes, while recall of buried details weakens (context rot) and each turn takes longer to process its input (prefill latency). With the 200K tokens of earlier Claude models, it tracks the same path until context passes 200K and the API rejects the request. The Claude Cookbook's context engineering notebook from March 20, 2026 shows both outcomes from a single baseline run, deriving the 200K view without a new agent session.